**Where does `withRawResponse()` go in the call chain?**

*Anthropic Java SDK. I want the raw response for a message call. Placement, return type, import?*

Put it between the resource and the method: after `messages()` and before `create(params)`. The call then returns an `HttpResponseFor<Message>`, which you import from `com.anthropic.core.http`.

```java
import com.anthropic.core.http.HttpResponseFor;
import com.anthropic.models.messages.Message;
import java.util.Optional;

HttpResponseFor<Message> raw = client.messages().withRawResponse().create(params);
Optional<String> requestId = raw.requestId();
```

The wrapper's `requestId()` method reads the `request-id` response header. Its return type is `Optional<String>`, so assigning the result straight to a `String` variable will not compile. Unwrap it with the usual `Optional` methods, such as `orElse(...)` or `ifPresent(...)`.